**I traced `credential_host_restricted` on my Claude Tag credential to a wildcard block entry. Do I just delete it?**

Not before checking its reach. With the Claude Tag API (beta, Claude Enterprise only), the simplest fix is dropping the host if the credential doesn't need it. Otherwise, list your Bundles, read each one's domain entries, and find the block entry that matches the host. Entries that require approval appear as block entries too.

Change the entry only if lifting the block is safe wherever its Bundle applies. Update it to list only the hosts that must stay blocked, replacing the wildcard that covers yours. Delete it only if no such hosts remain. If the API refuses the change, make it in claude.ai.